A developer at a fintech company reuses the key from the team's Claude-powered support bot to pull staff course records, and gets a 401. A second key gets a 403.

The Admin API endpoint for Claude Academy enrollments, `GET /v1/organizations/academy/enrollments`, needs the whole of an active Enterprise Admin API key. It returns 401 when the key is another kind, was disabled or deleted, or was only partly sent. A Developer API key doesn't work, and neither does a Console Admin API key. A truncated paste into a configuration file is worth ruling out too.

The 403 has a different cause, and its message takes this form:

```
Missing required scopes. Got: {scopes} Needed: {scopes}
```

It means the key lacks the `read:academy` scope. The solution is to create a key with that scope and send it in full.